No label comes out of the printer, although the shop owner clearly tapped "Allow". The bike-repair app gives its agent a print action that lives in the app's own code, and the developer assumed approval would set it off.

In Claude Managed Agents, that action is a custom tool, and its calls arrive as `agent.custom_tool_use` events. When such an event carries `evaluated_permission === 'ask'`, sending `user.tool_confirmation` with `result: 'allow'` grants permission only. The call is still the client's to run. In TypeScript, the approval path needs a second step:

```ts
await client.beta.sessions.events.send(session.id, {
  events: [{
    type: 'user.tool_confirmation',
    tool_use_id: event.id,
    result: 'allow',
  }],
})
if (event.type === 'agent.custom_tool_use') await printLabel(event) // app's own code
```

The app then reports the outcome with a `user.custom_tool_result` event, which a session can be idle awaiting.